Consider two products built on the Claude API's web search tool. The first prints Claude's answer on screen as it arrived, so it must also credit the original sources. The second rewrites the answer and merges it with its own articles before users see it, so its developers decide how to present sources in consultation with their legal team. Both take the source's link and title from the citations in the response, objects of type `web_search_result_location`.